After updating her desktop automation for a video-subtitling tool to the newer tool definition, a developer finds that her loop misses Claude's requests. It looks for a block named `computer`, reads an action field inside the input, and handles only one block per response.

That logic matches the earlier `computer_20251124` tool, which put actions in `input.action`. The computer toolset on the Claude API, `computer_toolset_20260801` (GA, no beta header), shapes calls differently. Each call is a `tool_use` block whose `name` is the member tool, meaning the specific action: `screenshot`, `left_click`, `type`, `zoom` and others. Each block also carries `"toolset_name": "computer"`.

Her loop should recognize desktop calls by `toolset_name` and dispatch on `name`. It must also iterate over every `tool_use` block in the response, because a turn often contains several calls, and each one needs its own `tool_result` in the next `user` message.